Every week someone on Gabriel's engineering team flips whether Claude answers untagged messages in the incident channel, and every week Gabriel, an Owner, flips it back.

Claude Tag lets him lock it. An Owner or a Claude Tag admin can set **Channel member edits** to **Block**, scoped to one channel, a workspace, or all of Slack. From then on, Claude declines when anyone asks in Slack to change **How Claude participates**, the per-channel setting for when Claude replies. Channel members also lose the ability to change it on the channel's Configure page.

Some people keep access. Owners and Claude Tag admins can still adjust the setting in Claude Tag admin settings. A channel manager can still adjust it on the Configure page of a channel assigned to them. Gabriel himself must use admin settings, since Claude refuses the Slack request from anyone.